# How to test an External Key config with curl (Claude API)

These steps check an External Key config against your KMS (key management service) through the Claude API's Validate External Key endpoint, `POST /v1/organizations/external_keys/{external_key_id}/validate`.

**1. Set your variables.** Put the ID of the External Key in `EXTERNAL_KEY_ID` and your API key in `ANTHROPIC_API_KEY`. The ID fills `external_key_id`, the endpoint's only path parameter. It is a string of up to 2048 characters.

**2. Send a POST with no body.** The URL already identifies the key, and the request declares an empty body with `Content-Length: 0`.

```bash
curl https://api.anthropic.com/v1/organizations/external_keys/$EXTERNAL_KEY_ID/validate \
    -X POST \
    -H 'Content-Length: 0' \
    -H 'anthropic-version: 2026-10-21' \
    -H "Authorization: Bearer $ANTHROPIC_API_KEY"
```

Your API key travels as a bearer token in the `Authorization` header. The `anthropic-version` header is an optional string on this endpoint, and the command above sets it to `2026-10-21`.

**3. Read the JSON that comes back.** Expect three fields:

| Field | Value |
|---|---|
| `type` | Always `"external_key_validation"` |
| `status` | `"failure"` or `"success"` |
| `error` | A message string when `status` is `failure`, otherwise null |

Look at `status` first. If it reads `"success"`, Anthropic's encrypt/decrypt roundtrip against your KMS key worked and `error` is null. If it reads `"failure"`, read the text in `error` for the message about what went wrong.